**Can I make every laptop keep Claude Code transcripts for the same length of time, and prove that it's happening?**

Set `cleanupPeriodDays` in managed settings, and every machine gets the same retention period for local transcripts. To check that the setting takes effect, collect the `retention_sweep` event from Claude Code's OpenTelemetry export. The retention sweep is the cleanup pass that deletes files past the retention period, and the event's `period_days` attribute lets you compare the period a machine used with your managed value.

Be careful about what this proves. The sweep doesn't cover every path, so some local Claude Code data stays on the machine until you delete it yourself. A missing event also isn't a failure on its own, since no sweep runs until someone starts Claude Code.